Repeating the session ID and the `Events` list at every send clutters a C# client of Claude Managed Agents (beta). One small function can capture both and accept whichever client event needs to go out, whether a user message holding a `BetaManagedAgentsTextBlock` or a tool confirmation. It works for all of them because its parameter is a `BetaManagedAgentsEventParams`, which it forwards to `client.Beta.Sessions.Events.Send`. Import `Anthropic.Models.Beta.Sessions.Events` first.

```csharp
using Anthropic.Models.Beta.Sessions.Events;

var events = client.Beta.Sessions.Events;
Task Send(BetaManagedAgentsEventParams e) => events.Send(session.ID, new() { Events = [e] });

await Send(new BetaManagedAgentsUserMessageEventParams
{
    Content = [new BetaManagedAgentsTextBlock { Text = "Summarize the build log" }],
});
await Send(new BetaManagedAgentsUserToolConfirmationEventParams { ToolUseID = call.ID, Result = "deny" });
```